**Q: Half my team lives in Claude Code, and a few people use Claude in Chrome. Now that the unified experience is on for our Team plan, I expect all of that to be lumped into the unified number. Right?**

It won't be. The new unified Claude experience combines chat and Cowork only, and its reporting line, Chat and Cowork unified, has the same scope. Other products keep their own lines. Claude Code usage is still reported under Claude Code, and Claude in Chrome usage is still reported under Claude in Chrome, even for members who have access to the unified experience. To see what your developers used in Claude Code, read that product's line.